**Subagent nesting and dynamic workflows in Claude Code**

Claude Code subagents, the isolated assistants that run in their own context windows, can nest up to five levels deep. Dynamic workflows go further and orchestrate tens to hundreds of background agents, without the user having to specify each detail of the subagent architecture. In a dynamic workflow, the orchestration plan and the intermediate results are held in script variables instead of Claude's context window. Anthropic's June 18, 2026 article "Steering Claude Code" says this enables scale without losing instructional fidelity.